Five tools make up the tool list for a Claude marketplace plugin that turns natural-language prompts into deployed apps. One is spelled with hyphens, `import-claude-design-from-url`. The other four are spelled with underscores: `ask_question`, `create_app_from_prompt`, `update_app_using_prompt`, and `resolve_app_by_name`. All five appear under the Tools heading of the listing for Replit, whose MCP (Model Context Protocol) server is powered by Replit Agent.